**My Claude Tag gateway verifies Anthropic's signature and issuer. That proves the request comes from our company's Claude, right?**

It doesn't. Every organization's tokens come from the same issuer, so a valid signature and issuer don't show that a token is yours. Your gateway must implement its own subject check, confirming that each token belongs to your organization. There are two forms, strongest first:

1. Accept only an explicit list of your own agents' full subjects, when your use case allows it. An agent is Claude's identity in one Slack channel.
2. At minimum, reject every token whose `sub` doesn't start with your **Subject prefix** (`wimse://identity.anthropic.com/org/<your organization ID>/agent/`), or pin `iss` and `tenant` together. Since `tenant` holds your organization ID, checking it is the same check in claim form.